**Is a plugin's security scan result the final word in Claude, or can someone let a version through anyway? I'd like to see both in the Compliance API.**

An administrator can allow a plugin version despite its scan's verdict, and both steps appear in `GET /v1/compliance/activities`.

`claude_plugin_security_scan_completed` records that a security scan of a plugin finished and produced a verdict. `claude_plugin_security_scan_override_updated` records an administrator allowing a plugin version in spite of that verdict. The same override type is also logged when the allowance is revoked, so an occurrence of it can mean either a grant or a withdrawal. Put both names in `activity_types[]` to follow scans and overrides together.